Fetching newer commits is something you ask the agent to do in self-hosted Claude Managed Agents. The server can start a session with your repository cloned into the sandbox, but it doesn't update that clone afterward. When the repository has moved on since the clone was made and the agent should work from the latest code, tell it to fetch.